A chief information officer at a logistics company has spent three budget cycles buying new tools and platforms and hiring engineers, and the board wants to know why so little has come of it. Anthropic's guide "The Code Modernization Playbook" describes this position in its chapter "Three trends blocking digital transformation." The guide says that many IT and engineering organizations struggle to achieve tangible ROI (return on investment) despite significant investments in tools, platforms and talent.

The chapter names three trends that stand in the way. The first is decreasing developer productivity. The second concerns talent acquisition and retention. The third is rising technical debt and security risks. The CIO can use these three headings to organize an answer for the board, asking under each whether the company's spending has touched that problem.